**Checking a prompt before release**

Before people depend on an instruction template from a Model Context Protocol (MCP) server, its author should confirm that the final text reads as intended, with values such as a document ID landing in the right spots. That check requires seeing the precise messages Claude will receive once variables are filled in. The MCP Inspector provides this pre-deployment view of MCP prompts.